**Worked example: a three-day pause of the Claude Compliance API**

A Claude Enterprise organization runs a nightly job that copies data out of the Compliance API. The job uses a Compliance Access Key, a key created in claude.ai with selected scopes. This one has two:

* `read:compliance_activities` lets it read organization-wide events from the Activity Feed, as it would for any key holding that scope.
* `read:compliance_user_data` lets it retrieve claude.ai chats, files, and projects, list the sessions that users run in Claude apps and agents such as Cowork and Claude Code, and pull those sessions' transcripts. Deleting chats, files, or projects would call for `delete:compliance_user_data`, which this key wasn't given.

An owner turns the Compliance API off on Monday at noon and back on Thursday at noon. On Thursday night the job queries the feed:

```
GET /v1/compliance/activities
```

| Period | Activity Feed events | Local session transcript content |
| --- | --- | --- |
| Monday noon to Thursday noon | New activity not recorded | Not captured |
| After Thursday noon | Recorded again | Captured again |

Events from before Monday noon were not deleted by the switch-off, so the feed's earlier history survives. Ordinary activity from the three days is absent, because recording picked up at Thursday noon and did not reach backward.

Local session transcripts have the same three-day hole. A local session that a user ran on Tuesday had no transcript content captured, and rerunning the job or creating a new key won't produce it.